What would break or slow down first if the team lost access to Claude tomorrow? Members of a Claude Enterprise organization may be asked that, along with which use of Claude a teammate should copy, what their most valuable recent work with Claude was, and how Claude changed the time it took. These four value-focused prompts are the default questions of in-app surveys, which Anthropic announced as generally available on October 28, 2026.